**Q: Setting up my first request to grab a file that Claude created in a chat, using the Compliance API. How do I authenticate, and what version string goes along with it?**

Follow Anthropic's example for the generated-file download endpoint, `GET /v1/compliance/apps/chats/generated-files/{claude_gen_file_id}/content`. It passes the Compliance API key as a bearer token in the `Authorization` header and sets `anthropic-version` to `2026-10-21`:

```bash
-H 'anthropic-version: 2026-10-21' \
-H "Authorization: Bearer $ANTHROPIC_COMPLIANCE_API_KEY"
```

Here `ANTHROPIC_COMPLIANCE_API_KEY` is a shell environment variable containing your key, and the double quotes let the shell expand it. The endpoint also lists an `x-api-key` header as optional, though the example authenticates without it. The request returns the binary content of a file the assistant created via tool use.